Someone learning to summarize documents with Claude can start with one simple method and build on it in stages: first a basic summary, then a multi-shot version of it, then advanced techniques, then an advanced RAG approach named Summary Indexed Documents. Once those methods are in place, the work turns to evaluating the summaries and improving them iteratively. This is the order followed by the Claude Cookbook guide "Summarization with Claude", published August 7, 2024.